A summary of a long PDF is two calls away in Ruby. The first call stores the PDF with the Claude Files API, and the second asks `claude-opus-5-6` to summarize it, citing the stored file by its `id` next to a text prompt. With Anthropic Ruby SDK 1.64.0 or newer, these calls are `client.files.upload` and `client.messages.create`, neither with a beta header for files.

```ruby
require "pathname"

file = client.files.upload(
  file: Anthropic::FilePart.new(Pathname("report.pdf"), content_type: "application/pdf")
)

client.messages.create(
  model: :"claude-opus-5-6",
  max_tokens: 16000,
  messages: [{ role: "user", content: [
    { type: "document", source: { type: "file", file_id: file.id } },
    { type: "text", text: "Summarize this document." }
  ] }]
)
```